Dmitri maintains a popular open-source library. His cloud audit log shows sign-ins he can't match to any teammate, and his Actions minutes are draining. The runs line up with strangers typing `@claude` in issue comments, even though those strangers were turned away.

This follows from the step order in a Claude Code GitHub Actions workflow that uses Amazon Bedrock, Google Cloud's Agent Platform or Microsoft Foundry. On a public repository, any user's comment containing the trigger phrase starts the workflow. The credential steps run first, and only afterward does the Claude Code GitHub Action check whether the commenter has write access. An unauthorized user is therefore rejected after the workflow has already generated a GitHub App token and signed in to the cloud provider, which leaves audit-log entries and consumes Actions minutes.

To avoid those runs, Dmitri adds a step that verifies the commenter's write access and places it before the credential steps.